**People on my project turn on fast mode once in Claude Code, forget about it, and keep paying the higher rate. Can it be something they have to choose every session?**

Set `fastModePerSessionOptIn` to `true`:

```json
{
  "fastModePerSessionOptIn": true
}
```

Normally `/fast` saves `fastMode: true` to a person's user settings, and later sessions on a supported model begin with fast mode on. With this key enabled, that saved value no longer takes effect at session start, so everyone types `/fast` in each session where they want it. The key is a Boolean, defaults to `false`, and can live in user, project, local or managed settings. One exception: a `fastMode: true` handed over through the `--settings` flag still applies to that session, unless `fastModePerSessionOptIn` was set in managed settings.